OAuth sign-in, a headers helper, and a TLS client certificate are the authentication methods for a managed MCP server, which is a connector that an administrator deploys to users of Claude Desktop on 3P. A headers helper is an executable that prints the request headers as a flat JSON object to stdout. An administrator sets up one of these methods if the server requires authentication.